Marcus, an account executive at a medical equipment distributor, has a meeting booked for tomorrow with four people he has never met. He knows the company's name and little else, and his agenda so far is a blank document titled "Tuesday."

The /call-prep skill in Claude Cowork's Sales plugin is built for this moment. It prepares a seller for a sales call with three things: account context, attendee research and a suggested agenda. Marcus adds the Sales plugin in Cowork and uses /call-prep for the meeting. The same plugin also includes /account-research, which researches a company or person for sales intel; /call-prep is the skill aimed at the call itself. One condition applies: where an admin manages plugins, the Sales plugin may not be available to Marcus yet.